# How to delete a finished Message Batch with curl on the Claude API

These steps remove one Message Batch through the Claude API at `api.anthropic.com`.

**1. Confirm that the batch is done.** The Claude API deletes a Message Batch only once its processing has finished. For a batch that is still in progress, cancel it before you try to delete it.

**2. Set two shell variables.** Put the batch's ID in `MESSAGE_BATCH_ID` and your API key in `ANTHROPIC_API_KEY`.

**3. Send the request.** The batch ID forms the last part of the URL, `-X DELETE` selects the HTTP method, and the key travels as a bearer token in the `Authorization` header.

```bash
curl https://api.anthropic.com/v1/messages/batches/$MESSAGE_BATCH_ID \
    -X DELETE \
    -H 'anthropic-version: 2026-10-21' \
    -H "Authorization: Bearer $ANTHROPIC_API_KEY"
```

**4. Read the reply.** Success comes back as HTTP 200 with a `DeletedMessageBatch` object, whose fields are `type`, `message_batch_id` and `id`:

```json
{
  "id": "msgbatch_013Zva2CMHLNnXjNJJKqJ2EF",
  "message_batch_id": "msgbatch_013Zva2CMHLNnXjNJJKqJ2EF",
  "type": "message_batch_deleted"
}
```

**5. Record the right field.** The batch ID appears twice in that body. Take it from `message_batch_id`. The `id` field is deprecated, and because it always carries the same value as `message_batch_id`, you lose nothing by ignoring it.